"The golden age of software engineering" is how the present felt to the CEO of the company behind the AI software engineer Devin, as he told Anthropic in a Q&A. To express the change he saw coming, he borrowed a comparison with two modes of the game Minecraft: everyone has spent a long time in survival mode and will pretty soon be in creative mode. That CEO is Scott Wu of Cognition, and he credited the Minecraft line to co-founder Walden Yan.